# Questions developers asked about Claude Code 2.1.328

The answers describe Claude Code 2.1.328, released November 19, 2026.

**Why did `/code-review` stop suggesting cleanups?**
On most models it was narrowed to bugs and CLAUDE.md violations. For reuse, simplification and efficiency cleanups, run `/simplify`.

**What do the new review labels look like?**
On most models each finding was given a mark of Important, Pre-existing or Nit. Each summary ends with a suggested fix, and the list for a clean review reads "Code review found no issues."

**I pressed Enter several times in `/bug`. Did a report go out?**
Repeated Enters no longer send a report or open GitHub. The command was changed to ask Yes or No first.

**Why did my session open in auto mode?**
The release added auto mode for Claude Opus 4.6 and Sonnet 4.6 on Amazon Bedrock, Google Cloud's Agent Platform, Microsoft Foundry and Claude apps gateway, and interactive sessions without a permission mode start in it. Plan mode and Bash prompts for those models on third-party providers also began to use and offer auto mode; `disableAutoMode` switches both off.

**A Bash command was refused with a message that the sandbox is off. What happened?**
The sandbox could not start. Unless `sandbox.failIfUnavailable` is set, this release reports that failure by refusing the next sandboxed Bash command and stating that the sandbox is off for the session.

**Why did a rewritten command run unsandboxed?**
When a PermissionRequest hook rewrites a shell command into a sandbox-excluded command, 2.1.328 runs the result outside the sandbox.